A frontend developer is splitting a port among several agents and worries that separately written files will not fit together. She wants to know what kinds of mismatch showed up when someone else tried it.

In Steps 3–4 of Run 1 of the Claude Code Migration Kit (toml 0.10.2, Python to TypeScript, 2026-06-10), 5 files were translated against the amended rulebook. The queue runner reported burndown, and `verify` confirmed no empty targets. The TypeScript compiler, tsc, ran in-loop, so Step 4 dissolved into Step 3 as the kit documents. It caught exactly 2 cross-file errors. One was a duplicated type alias. The other was a callback signature narrower than the Python code's duck typing. Both were fixed in one referee round, according to the run notes.